**Getting `Could not read the repository git config to neutralize filter drivers` when Claude Code creates a worktree. Fix?**

Claude Code was unable to read the repository's `.git/config` file. File permissions are one example of what can block it, so check those first. The wording of the message comes from a step in worktree creation: Claude Code skips filter drivers, which are shell commands, that are defined in the repository's own config. Make `.git/config` readable, or resolve whatever else prevents reading it, and then retry the worktree creation.